What should a chat interface display when Claude's answer breaks off because a safety classifier stepped in? The fragment gets dropped, and the user sees either the app's own wording or the `explanation` that the Claude API supplies in `stop_details`. Timing is harder with streamed responses, where words may have been rendered before the decline is known. That situation needs its own handling and goes by the name streaming refusal.